A bank's collaboration team runs many Slack workspaces under one Enterprise Grid organization. When an engineer there sends `@Claude connect` to set up Claude Tag, the refusal doesn't mention a workspace installation. It refers to "this Slack organization's Claude app installation" being out of date, and he isn't sure who should act or where.

On Slack Enterprise Grid, this is the Grid wording of the out-of-date installation message, which means the app lacks a permission Claude now needs. It asks a Slack organization admin to reinstall the org-wide app. That admin starts the reinstall from inside one of the Grid's workspaces and chooses **Install to entire organization**. The engineer therefore passes the message to a Slack organization admin, and `@Claude connect` is run again once the updated permissions are approved.